Twenty-five is the most published artifacts that one local Claude Code session can keep watch on at once. Before October 14, 2026, a local session stopped at 10, so someone following 15 artifacts would have been over the cap. The higher number came with Claude Code 2.1.299 as an improvement to artifact watching.